**Holding a big rewrite until the owner nods**

A vineyard's online shop has four hundred wine descriptions, and the owner wants to see how the agent intends to rework them before any rewriting starts. The developer assumed the platform would pause by itself and show a plan.

Claude Managed Agents (beta) does not pause there. A workflow run, the background execution of a program that the agent writes to run many agents, has no approval step. The agent starts the run in the same turn in which it writes the workflow.

The pause has to come from an instruction. Tell the agent to describe the run and to wait for your approval, for example: "Describe the run you plan for the wine descriptions, then wait until I approve it." Should a run begin without that approval, ask the agent to stop it.